`assistant-ui/` is a Claude Managed Agents quickstart in Anthropic's claude-quickstarts repository. It places a spreadsheet analyst in a browser chat built entirely from assistant-ui primitives and requires no third-party credentials. Managed Agents sessions serve as the thread list and are the app's only state. The sidebar is `sessions.list`, and reopening an old chat replays its event log through one pure reducer. Files attached in the composer upload to the Files API and mount into the sandbox before the message is sent.